Camille is checking a nightly run of a recipe site's food safety Q&A script. The script lists Claude Haiku 5.5 first, yet one entry shows a different model name, and she suspects a configuration mistake.

The script is a refusal retry loop in Python. It sends one request to `claude-haiku-5-5`, moves to `claude-sonnet-5-5` if the response has `stop_reason: "refusal"`, and finishes with this line:

```python
print(response.model, response.stop_reason)
```

The entry that caught her eye reads:

```text
claude-sonnet-5-5 end_turn
```

Nothing is misconfigured. The first word is the model behind the final response, and the second is its stop reason. Together they say that Claude Haiku 5.5 declined this request and Claude Sonnet 5.5 answered it. Had both models declined, the loop would have ended with `refusal` as the stop reason.